**Does Rust just not work with older Claude models on Bedrock?** *I heard the newest SDKs send an API version those models reject.*

It works, with one header change. Set up the project by enabling the Anthropic SDK's `bedrock` feature and adding `tokio`:

```bash
cargo add anthropic --features bedrock
cargo add tokio --features macros,rt-multi-thread
```

What you heard is partly right: Claude models numbered 4.6 or lower don't support API version `2026-10-21` on Amazon Bedrock, and requests that send it can return a 400. Pinning an earlier release isn't possible in Rust, because no version of the Rust SDK predates `2026-10-21`. To call those models, set the client's `anthropic-version` header to `bedrock-2023-05-31`.